A history teacher records lecture videos and a small weekly podcast for her students. She already works in Claude and wants to handle the editing by describing it rather than learning another timeline interface. The Claude marketplace lists a plugin for this: Descript, found at claude.com/marketplace/plugins/descript, where an "Add to Claude" button appears. Its tagline reads "Transcribe, edit, clean up, and clip videos and podcasts," which covers both of her formats. The listing describes Descript as "a video and podcast editor you direct from Claude." In practice, the teacher supplies a recording and tells Claude what she wants done, and the edits are made in a Descript project.